**iOS Simulator pane under organization policy**

The iOS Simulator pane streams a simulated device's screen inside Claude Code Desktop and is in public beta on macOS. In an organization that manages Claude Code, the simulator tools may be disabled by policy. When that is the case, the pane may not open as Claude runs your app, so organization policy belongs on the troubleshooting list alongside the Xcode install and the Claude Desktop version.